A developer running a recipe assistant on the Claude API has marked the long system prompt for reuse. She has been timing responses with a stopwatch script to guess whether the reuse actually happens. The answer is already in every response. Prompt caching stores a prompt prefix so that later requests can reuse it, and the response's `usage` object reports that activity in three fields:

| Field | What it counts | Price |
|---|---|---|
| `cache_creation_input_tokens` | Tokens written to cache on this request | About 1.25× write premium |
| `cache_read_input_tokens` | Tokens served from cache on this request | Discounted, differing by model |
| `input_tokens` | Tokens that were not cached | Full price |

She can drop the stopwatch and log these three counts for each request. They separate what was stored, what was reused and what was processed at the full rate.